The copy editor at a small history journal receives a manuscript with sixty citations, and a few of them look odd. One title seems slightly off, and she can't recall ever hearing of another paper. She wants to know which entries are sound before the piece goes to print.

The check-references skill in the OpenAlex plugin for Claude handles this. It checks a reference list or a set of citations against OpenAlex, an index that the plugin's listing calls free and open and that covers the world's scholarly research. Three kinds of problem get flagged: references that don't exist, references that don't match, and references that were retracted. The skill is meant for cases such as a user pasting a bibliography or citations, so the editor can paste the manuscript's reference list into Claude with the plugin added.